An e-learning company's grading agents get their access through two authorization servers, run by different departments. The key-swap plan lists only the MCP gateway's owner as a person to notify.

The list is incomplete. When self-hosted Claude Managed Agents uses workload authorization grants, more systems count as receivers of the agent identity key, in a planned key change as well as in a leak. Each authorization server is a receiver, and so is the client registration for each `client_id` setting. The receiver rules therefore cover them: in a planned change, the servers don't sign with the new key until all of them have it. Send every key set that you publish to every authorization server's administrator, which means both departments here. For a leak, also follow the guidance titled "If the signing key leaks".